Conflicts between host rules in Claude Tag resolve toward the channel first and toward blocking second. When a channel's Bundle and a workspace's Bundle both match a request from Claude, the channel's ranks higher. When the competing matches, whether domain entries (allow or block rules for hosts) or credentials, sit at one level, the block entry prevails. This ranking is called the order of precedence, and it governs entries created through the beta, Claude Enterprise-only Claude Tag API.